# Questions and answers: what specific Compliance API activities cover

These answers concern activity types returned by `GET /v1/compliance/activities` in the Compliance API.

*Does opening a skill in Claude count as a download?*
No. `claude_skill_downloaded` requires a member to explicitly bring the skill's files to their device, by using Download in Claude, saving a single file from the skill viewer, or requesting an install from one of their Claude apps. Views, background syncs and reads by services acting for the member are excluded.

*What was in the file when I see `claude_survey_responses_exported`?*
An organization admin downloaded an in-app survey's responses as CSV, one response per row. A row gives the answers, the submission time, the product answered in, the groups, department and cost center through which the member was invited, and the member's email address. The email is blank once it is unavailable, for example after the member leaves.

*Is every personal setting change logged?*
No. `claude_user_settings_updated` covers `web_search_enabled`, `artifacts_enabled`, `analysis_tool_enabled`, `mcp_tools_enabled`, `google_calendar_integration_enabled`, `conversation_preferences`, `cowork_global_instructions`, `account_advisor_memory_enabled`, `cli_op_permissions_enabled`, `claude_code_workflows_enabled`, `claude_code_pr_steward_enabled` and `claude_code_pr_steward_instructions`. It also covers `enabled_saffron` (memory) and `past_chat_search_enabled`, each when saved for one organization. Other settings can turn up in older events.

*How do CLI permissions set by an admin appear?*
An admin setting or clearing a plugin CLI's per-op permission ceiling is logged as `cli_plugin_exec_policy_updated`, distinct from the personal setting `cli_op_permissions_enabled`.

*Which types show views and tag edits on a Claude project?*
Use `claude_project_viewed` for views and `claude_project_tags_updated` for tag values set, changed or removed.

*What is `claude_pubsec_identity_configured`?*
It marks a SAML IdP (identity provider) configuration update for a public sector organization.